**Answering a call whose tool name the loop does not handle**

A loop for Claude's async tools on the Messages API stores a response only when all its calls have results, so a call with an unrecognized name still gets an answer. Anthropic's Python example neither skips the call nor raises an exception. It reports a failure and repeats the name it received:

```python
{
    "type": "tool_result",
    "tool_use_id": call.id,
    "content": f"Unknown tool: {call.name}",
    "status": "failed",
}
```

The block joins the other answers in the next `user` message, carrying `"status": "failed"` and the text "Unknown tool:" followed by the name.